**When is an image required in the reply?**

Capturing the screen after every desktop action is unnecessary in computer use on the Claude API. With the computer toolset (`computer_toolset_20260801`), just two actions call for a picture in return, `screenshot` and `zoom`, and a plain `OK` answers the rest. Imagine a turn containing `left_click`, `type` and `screenshot`: the following `user` message holds three `tool_result` blocks, two saying `OK` and one with an image. All three echo this field:

```json
"toolset_name": "computer"
```